**Q: Claude won't save anything to my project's memory. What am I missing?**

Check whether memory is on in claude.ai. In Claude Code Projects (public beta), Claude can read and save project memory, its stored notes about the project, only when it is. If it's off:

1. Turn on memory in your claude.ai settings, under Capabilities (claude.ai/settings/capabilities).
2. Restart Claude.
3. Start a new thread.

On a Team or Enterprise plan you might be unable to complete the first step yourself. In that case, ask an Owner to allow memory for your organization or for your role, then turn it on and continue with the restart and the new thread.